**Edge cases for `CompactBeforeNextTurn()` in the Go SDK: what happens if there is no next turn, or if I call it before the run has even started?**

Both cases are defined for the Anthropic Go SDK's tool runner under the `compact-2026-09-04` beta, which you pass in `Betas`. The method schedules a compaction, meaning a summary that replaces the message history.

When the current turn turns out to be the final one, the runner compacts and then stops. The last message of the run is therefore the compaction response, so code that reads the final message should expect it.

When you call the method ahead of the first turn, the compaction goes out as the very first request. The exception is a runner that begins by resuming a stopped turn, where the compaction is not the first request.